A manufacturing company's departure workflow deletes former engineers from Claude Enterprise (claude.ai), yet one of them reappears on the member list a week later. His company login was never switched off.

Removing someone while their identity provider account remains active lets automatic provisioning add them back at their next sign-in. The workflow should therefore deal with that account too.

Claude Enterprise offers two ways to keep a person out. One is removal, through `DELETE /v1/organizations/users/{user_id}` in the Admin API with the `write:members` scope, or only in the identity provider if it manages membership. The other, for organizations that require single sign-on, is disabling the identity provider account. Disabling blocks new sign-ins but leaves the person in the member list. The beta sign-out endpoint, `POST /v1/organizations/users/{user_id}/sign_out`, is not a substitute, because the member can sign back in immediately.